The seven mindsets in Claude Academy's tutorial "Building AI-fluent organizations" are beliefs about AI that leaders should look for in their organization. The tutorial presents them as a working list because AI is changing fast. They are also not exclusive categories: people often hold several of the mindsets at once, and they move back and forth between them over time.